An online shop wants its returns assistant, built on the Claude API, to answer faster. The developer writes down a quality bar, runs today's setup on the eval, and finds that the assistant already in production falls short of it.

A measured latency search, which compares many changes on an eval against a baseline (the current setup), plans for this outcome. When the baseline fails the quality bar, the first job becomes finding a configuration, a combination of model, effort and thinking, that does clear the bar. That configuration serves as the baseline from then on. Every later pass, meaning a run of several configurations over the same tasks, includes the baseline, so the shop's candidate speed-ups are compared with a setup of acceptable quality.